**I deleted a review file from our EFS bucket and an old version is still there. Why?**

That is how the S3 bucket for Enterprise Frontier Safeguards (EFS) on Claude Platform is configured. Review files are cases, summaries, notices and your responses. When one expires, gets replaced or is deleted, it remains as a noncurrent version for a further period equal to `review_expiry_days`, the Terraform variable that sets review file expiry (default 2555). Summaries are the exception, with a noncurrent version lasting no more than 3 days.

This retention lets you go back and read earlier versions of a case. If you want a review file gone right away, delete every one of its versions.